**Not-found errors on deployment runs**

Five `error.type` values on a Managed Agents deployment run (beta, Claude API) mean that a resource no longer exists:

- `environment_not_found_error`: the deployment's environment is gone.
- `vault_not_found_error`: a vault referenced by the deployment is gone.
- `file_not_found_error`: a file resource referenced by the deployment is gone.
- `skill_not_found_error`: a skill referenced by the deployment's agent is gone.
- `session_resource_not_found_error`: a referenced resource is gone and its kind was not reported.

Each error object also carries a `message` string.